A team building a support assistant on the Claude API might expect to write a routine that condenses old messages once chats get long. That routine isn't required. Claude can write the summary server-side, and the summary then stands in for the earlier turns. Compaction is the name of this feature, offered in beta either on demand or at a token threshold.